**Q: Authentication against Zoom succeeds, but one API operation keeps failing. A teammate says I should look at permissions before I start picking apart the endpoint. Is she right?**

She is, according to the REST API preflight runbook in the partner-built Zoom plugin (Anthropic's knowledge-work-plugins repository). Its advice reads: "If auth works but operation fails, check scope and resource ownership before endpoint debugging."

That gives you two things to look at first. Scope means whether the token contains the permissions the operation requires; the runbook also says to re-authorize after scope changes. Resource ownership means who owns the Zoom resource you're acting on. Move on to debugging the endpoint only after checking both.